`GET /rooms` and `POST /rooms` are the core collection endpoints of the Zoom Rooms API, as listed in the partner-built Zoom plugin for Claude (file `partner-built/zoom-plugin/skills/rest-api/references/rooms.md` in the GitHub repository anthropics/knowledge-work-plugins). Both paths are relative to the base URL `https://api.zoom.us/v2`. The `GET` call lists Zoom Rooms and carries the operation ID `listZoomRooms`. The `POST` call adds a Zoom Room and carries the operation ID `addARoom`.

```
GET  https://api.zoom.us/v2/rooms   # listZoomRooms
POST https://api.zoom.us/v2/rooms   # addARoom
```